**Q: My recollection is that Anthropic's clinical-trial-protocol skill uses 80% as the compliance cutoff and ties the per-protocol population to it. Do I have that right?**

Yes. The clinical-trial-protocol skill in the anthropics/healthcare repository on GitHub states that at least 80% compliance with the study intervention is typically expected, and it defines the per-protocol population as participants with ≥80% compliance. A participant at exactly 80% therefore qualifies. The skill presents the figure as typical, under the acceptable compliance threshold in protocol Section 6.5, Study Intervention Compliance. Compliance here means, where a calculation applies, actual doses taken divided by expected doses, times 100%. Protocols produced by the skill are preliminary and do not substitute for professional biostatistician review.